**`thread.append(...)`**

`thread.append(...)` adds messages to an SDK message thread helper and makes no request. The helper is the SDK object that drives message threads, a Claude API beta (`message-threads-2026-08-12`) that keeps a conversation on the server for a short time so that later turns upload only what is new. The method's spelling depends on the language:

```
Python, TypeScript, Java, Ruby  thread.append(...)
C#, Go                          thread.Append(...)
PHP                             $thread->append(...)
```